Being a good fit does not save an opportunity that is due in four days and also requires registering on a portal; it gets rejected because the deadline is not feasible. A recompete where the incumbent is happy is usually rejected as well, though that rule is stated less absolutely. Both judgments come from the daily-feed filter of Anthropic's grant-rfp-writer skill in the Small Business plugin.